Feeding context into Claude is the first step of the recommended Claude Code workflow for building a feature. You identify the files in your codebase that are relevant to what you want to create, then ask Claude to read and analyze them before it builds anything. Those files give Claude examples of your coding patterns and show it existing functionality it can build upon. For example:

```
Read the math.py and document.py files
```